A German GmbH or UG that wants Claude to look up its bookings and receipts, write its invoices, or prepare filings for the Finanzamt (tax office) and Gewerbeamt (trade office) can find a connector for this work in the Claude marketplace. It is called Legistry, and its listing describes its scope as formation, bookkeeping and annual financial statements for those two company forms.